Context awareness tags aren't injected on Claude Haiku 5.5, which is a behavior change from Claude Haiku 4.5. A developer who wants the model to work within an explicit budget during an agentic loop should use task budgets instead. Task budgets are in beta. The change matters mainly to agent code migrating from Claude Haiku 4.5 to Claude Haiku 5.5 that relied on the injected tags.